**Q: Our team points Claude Desktop at a custom gateway we run in-house. Will Web Search just work through it, or is there something we have to do first?**

That depends on the gateway. When Claude Desktop on third-party (3P) uses a gateway as its inference provider, Web Search is available only if the gateway does one of three things:

- implements Anthropic's `web_search` server tool,
- passes that tool through to a provider that implements it, or
- runs the search itself.

You set up gateway-side search in the gateway's own configuration, and the results come from whichever search backend the gateway is wired to. If your gateway does none of the three, configure Claude Desktop's built-in web search, which runs in the app and works on any provider.